**Redirect URIs that skip the domain check but not the review**

Editing a redirect URI on `localhost` for a live Linked billing app triggers an Anthropic review, unless the organization has invoiced billing, even though that URI needs no domain proof. The same treatment applies to `127.0.0.1` and `[::1]`. In the Claude Platform OAuth beta these three hosts make up the local redirect URIs, which are excused from the rule that redirect URIs sit on the homepage's domain and which the Claude Console doesn't check for proof.